Upgrading an executor from Claude Fable 5.1 to Claude Fable 5.2 while leaving its advisor on an older model produces a 400 `invalid_request_error` from the Claude API. The advisor has to be Claude Fable 5.2 or Claude Mythos 5.2, so update both in the same change. Do this in new conversations: changing the advisor's `model` edits `tools`, and sending earlier thinking blocks back afterward fails the prefix check unless the beta `"drop_block"` setting is on. The pairing requirement belongs to the advisor tool, which is in beta.